**Q: Our internal mail relay has a certificate that we issued ourselves. The self-hosted Managed Agents server logs `the certificate is signed by an authority this host does not trust`. Do we have to replace the certificate?**

Replacing it is one of two options. The message means that your self-hosted Claude Managed Agents server doesn't trust the certificate authority that signed the certificate. You can switch to a certificate issued by an authority the server already trusts. Alternatively, keep your certificate and set up the server to trust your own certificate authority.

Restart the server after either change. A similar-looking error, `the certificate is not valid for the configured host`, has a different fix, which is setting `mail.host` to a name on the certificate.